A new Claude Managed Agents session blocks on tools unless you ask otherwise: its agent waits for the results of its tool calls before doing anything more. No argument is needed to get this behavior, because leaving `async_tools` out of the create request is equivalent to `{"type": "disabled"}`. Code that serializes unset options as `null` needs care here, since the API answers a `null` in `async_tools` with a 400 instead of treating it as off.